Nadia uses Claude Code only inside VS Code. Her company's policy allows the official Anthropic plugin marketplace, but it never showed up on her laptop.

Claude Code registers that marketplace automatically at a machine's first interactive terminal session when `strictKnownMarketplaces` allows it, and machines used only through the VS Code extension are among those commonly missed. There are two fixes. Nadia can run one command:

```bash
claude plugin marketplace add anthropics/claude-plugins-official
```

Her administrator can instead handle every missed machine by adding the marketplace to `extraKnownMarketplaces`, the key that registers missing marketplaces, in the same `managed-settings.json`. That key takes a named marketplace with a nested `source` object, here:

```json
{ "source": "github", "repo": "anthropics/claude-plugins-official" }
```

The same remedies apply to non-interactive environments and to machines that earlier ran under a blocking policy.